Debugging an HTTP 400 from a request that uses `output_config.format` or a `strict: true` tool should include a read through the schema when the model is Claude Sonnet 5.6 or Claude Opus 5.6. On those models, Claude API structured outputs return a 400 for any keyword that JSON Schema does not define. Typical culprits are a custom keyword like `x-order` and `nullable`, which belongs to OpenAPI and not to JSON Schema.